An operations director, Kwame, spent a year getting his company to agree on what counts as a severe outage, who takes charge and who updates executives. He wants to know whether adding Claude to on-call means throwing that work away.

It doesn't, because Anthropic's On-Call Kit (anthropics/oncall-kit) is not an incident-management framework. Severity levels, incident command and stakeholder communications remain the team's existing process, and the kit plugs into it. The connection point is `ONCALL.md`, the kit's standing policy file, which links to the process Kwame's team already has.

Two limits follow. The kit never runs an incident, so his incident commanders keep their role. It also never talks to stakeholders beyond the channel, so updates to executives still come from his people.